The Web Inspector UI, Inspector Core and the CLI and TUI Inspectors were the In Progress work items in the Model Context Protocol (MCP) Inspector V2 Working Group charter adopted on 2026-04-11. Cliff Hall and Ola Hungerford owned the Web Inspector UI, made of Mantine/TypeScript "dumb" components with real MCP/Core interfaces. Bob Dickinson owned the Inspector Core shared-code architecture as well as the CLI (command-line) and TUI (terminal UI) Inspectors.